Setup has passed for a marina-booking service's Claude Enterprise MCP tunnel, and the developer wants to clear out the one-time install credential. He plans to remove both the Kubernetes Secret and the setting that points to it.

Only the Secret goes. If a setup token was stored for this install, he deletes it before the token is revoked:

```bash
kubectl -n mcp-tunnel delete secret tunnel-setup
```

The `certificates.setupTokenSecret` value remains as it is, since later upgrades and syncs work even though the Secret no longer exists.

The deletion is not a revocation. The token stays valid, and its holder can add or revoke a certificate authority on the tunnel, until it expires or an Owner revokes it under **Setup tokens** on the tunnel's page in claude.ai.